`client.messages.stream` needs only `model`, `max_tokens` and `messages` in a minimal streaming call with the Claude API TypeScript SDK. The object it returns is iterated with `for await`. Response text sits in `event.delta.text`, and it is written out when the event is a `content_block_delta` whose `delta.type` equals `text_delta`. This example uses Claude Opus 5.6.

```typescript
const stream = client.messages.stream({
  model: "claude-opus-5-6",
  max_tokens: 64000,
  messages: [{ role: "user", content: "Write a story" }],
});

for await (const event of stream) {
  if (
    event.type === "content_block_delta" &&
    event.delta.type === "text_delta"
  ) {
    process.stdout.write(event.delta.text);
  }
}
```